**Outcomes in Claude Managed Agents: GA yet? Which header, which platforms?**

Still beta. Defining outcomes, which means telling a session what the end result should look like and letting the agent iterate toward it, is a Claude Managed Agents feature under the beta header `managed-agents-2026-04-01`.

Three platforms offer it, each with beta status:

- the Claude API
- Claude Platform on AWS
- Claude Models on Google Cloud (Anthropic managed)

The Python SDK calls for creating a session and sending the outcome event sit under the beta namespace as well: `client.beta.sessions.create(...)` and `client.beta.sessions.events.send(...)`.